As soon as a query about an acquisition target returns, its results are to be written to an intermediate file. The target profile goes to `company-profile.txt`, raw financial values to `financials.csv`, segment data to `segments.csv` (omitted if none came back), business relationships to `relationships.txt`, the company's multiples to `valuation.csv` and peer data to `peer-comps.csv`. Any ownership information that turns up is folded into `company-profile.txt` instead of a separate file. All six live in `/tmp/tear-sheet/`, under the instructions of the Corporate Development reference in the S&P Global plugin's tear-sheet skill.